# Comparison note: credentials and permissions after a copy and after an export

An IT team planning a device refresh for Claude Desktop on third-party (3P) should expect users to re-enter credentials whichever way the data moves. A copy is an administrator's transfer of data folders. An export is a zip file that the user creates and imports.

| Item | After a copy | After an export |
|---|---|---|
| Sign-ins | Sign in to the inference provider if the app asks | Sign-ins don't move |
| API key | Re-enter the provider key if it was saved in the in-app configuration window | Saved API keys don't move |
| Connectors | Reconnect each one | Don't move |
| Environment variables for Code sessions | Enter them from their original source | Don't move |
| Plugin setup | Add needed keys, sign-ins, or settings | Plugin settings don't move |
| Permissions | Set command permissions for plugins | Tool permissions such as **Always allow** and **Blocked** don't move |

The original source matters for Code session variables because the app masks the values it has saved.

An export also leaves behind desktop extensions, marketplaces, plugins other than those the user uploaded, and app preferences such as language, theme, and notifications.

Local MCP servers are a partial case in an export. The servers that the user added move if the organization allows them, but the values of their environment variables don't. Until the user enters those values on the new device, a server might not work, or might run without a limit that a variable had set.